Marta runs a small guesthouse, and a guest has arrived who shares no language with her. The guest's phone battery is dead, so there is only Marta's phone between them, and she needs to explain where to park and when breakfast is served.

Anthropic's Claude changelog announced a feature for this kind of moment on December 17, 2026, under the headline "Claude can now translate conversations out loud." The feature is called live translation. It lets a user and someone who speaks another language share one phone while Claude translates out loud for both of them, so a single device is enough for Marta and her guest. The changelog lists live translation as a Voice feature of Claude for the Individual account type, and it is in beta.